**Our security software was blocking the `claude-code-fixed` folder on Macs. If I allow it next month, Claude Desktop will just start using it again, won't it?**

Not necessarily. That folder holds a copy of the agent helper, the binary that Claude Desktop can use to start a Code session on macOS. When security software blocks the copy, one Code session can fail to start. Claude Desktop then falls back to the helper at its regular `claude-code` path until the user restarts the app. If the copy remains blocked the next time Claude Desktop checks it, the app goes 90 days without using any copy, and allowing the folder during those 90 days doesn't change that.